In a fantasy role-playing game, the tavern keeper's lines come from Claude Fable 5.2 (`claude-fable-5-2`). The developer wants the character to answer without deliberating and goes looking for an off switch.

None exists on this model. Adaptive thinking, where Claude determines when and how much to think, is always on and can't be turned off for nine models:

* Claude Fable 5.2 (`claude-fable-5-2`), 5.1 (`claude-fable-5-1`), and 5 (`claude-fable-5`)
* Claude Mythos 5.2 (`claude-mythos-5-2`), 5.1 (`claude-mythos-5-1`), and 5 (`claude-mythos-5`)
* Claude Opus 5.6 (`claude-opus-5-6`) and 5.5 (`claude-opus-5-5`)
* Claude Sonnet 5.6 (`claude-sonnet-5-6`)

The control that remains in the Claude Messages API is depth. Sending `output_config: {"effort": "low"}` selects the level with the least thinking. Thinking tokens also count toward `max_tokens` on these models, so the limit has to be high enough for the whole response.